Positive feedback for support agents' responses rose 73%, and key performance indicators for telecommunications-related tasks improved 37%, after a fine-tuned Claude model was embedded in customer support operations. Those numbers come from Eric Davis, Vice President, AI Tech Collaboration Group, as quoted by Anthropic on July 10, 2024. The company that trained the custom model is SK Telecom, among the largest telecommunications operators in South Korea.